**Test plan for a function that classifies compaction pauses**

*Unit under test.* `classify` is a Python SDK helper for threshold compaction in the Claude Messages API (beta header `compact-2026-01-12`). Requests carry a `compact_20260112` edit with `pause_after_compaction` set to `True`, which makes the API stop after its summarization step and return a `compaction` block, the block that holds the summary.

```python
def classify(response):
    block = next((b for b in response.content if b.type == "compaction"), None)
    if block is None:
        return "no_pause"
    if block.content is None:
        return "pause_without_summary"
    return "pause_with_summary"
```

| Case | Stop reason | Block `content` | Expected result |
| --- | --- | --- | --- |
| Summary written | `compaction` | summary text | `pause_with_summary` |
| No summary written | not asserted | `None` | `pause_without_summary` |
| Safeguards blocked the summary | `refusal` | `None` | `pause_without_summary` |

*First case.* The response holds the `compaction` block and nothing else. Assert that the caller appends `response.content` as an assistant message and then issues a new request, again with the `compact_20260112` edit, to obtain Claude's reply.

*Second case.* The API pauses whether or not it produced a summary. Assert that the original messages survive into the next request. The empty value depends on the language: `null` in general, `None` in Python, `nil` in Ruby, `Optional.empty()` in Java and `""` in Go, with the field named `Content` in C# and Go.

*Third case.* Assert that the original messages are retained here too, and that the caller reads `stop_details` for a policy category, which may be absent. Java and PHP spell the field `stopDetails`; C# and Go use `StopDetails`.

*Regression guard.* Replace the block search with `response.stop_reason == "compaction"` and confirm that the third case fails. A stop-reason test overlooks refusals, whereas searching for the block finds every pause.